**For our security review: does the Claude connector fetch an item before it checks the label, or after?**

It depends on the item. On Claude Enterprise plans with Microsoft Purview sensitivity label blocking set up, the Microsoft 365 connector reads a SharePoint or OneDrive file's label first and downloads the file only afterwards. Microsoft's search results can carry a short excerpt of a file, and the connector strips that excerpt before Claude sees it.

Email works in the other order. For a message or an attachment, the connector's server has to retrieve the item in order to read its label. It then withholds the item from Claude if the label is blocked or can't be determined.